A CI script may want only the number of Important findings (bugs to fix before merging) that Claude's Code Review service reported on a GitHub pull request. That number is the `normal` count, and the GitHub CLI can print it from the first line of the `Claude Code Review` check run's `output.text`:

```bash
gh api repos/OWNER/REPO/check-runs/CHECK_RUN_ID --jq '
  (.output.text | split("\n") | first
 | scan("^<!-- code-review-severity: (.*) -->$")[0] | fromjson)?
  // error("no severity line") | .normal'
```

Without the trailing `| .normal`, the command returns all three counts with keys in alphabetical order, for example `{"nit": 1, "normal": 2, "pre_existing": 0}`.